**Replacement semantics of `tools` and `mcp_servers` updates**

A `tools` or `mcp_servers` update on a Claude Managed Agents session (beta) is a full replacement. The array in the request becomes the new value and is not merged with the old one, so an entry that is left out of the array is gone from the session. Preserving existing entries takes three steps: `GET` the session, modify the array, and `POST` it back.